**The `version` field in a Claude Code plugin's `plugin.json`**

`version` in `plugin.json` identifies a release of a Claude Code plugin, and an author can handle it in one of two ways. The first is to set it and increment it on every release:

```json
{
  "name": "deploy-helper",
  "version": "1.0.0"
}
```

The second is to omit it, which is an option in a git-hosted marketplace (a JSON catalog of plugins kept in a git repository). With the field omitted there, Claude Code uses the commit SHA instead.